**Monitoring and usage analytics for Claude organizations**

Monitoring and usage analytics serve people who manage an organization on Claude. Monitoring is the way to export Claude Cowork activity. Usage analytics, offered for Team and Enterprise plans, show usage across the organization's members. Both are relevant in the unified Claude experience, where chat and Cowork share one conversation; Team and Enterprise organizations have that experience when **Chat and Cowork unified** is turned on.